**How do I set up a request with both citations and prompt caching in Python?**

*Quick one: where do `citations` and `cache_control` go if I want both on the Claude Messages API?*

Put the two fields side by side on the same `document` block, then follow it with a `text` block holding the question. This example uses the Anthropic Python SDK with `claude-opus-5-6`:

```python
import anthropic

client = anthropic.Anthropic()

long_document = (
    "This is a very long document with thousands of words..." + " ... " * 1000
)  # Minimum cacheable length

response = client.messages.create(
    model="claude-opus-5-6",
    max_tokens=1024,
    messages=[
        {
            "role": "user",
            "content": [
                {
                    "type": "document",
                    "source": {
                        "type": "text",
                        "media_type": "text/plain",
                        "data": long_document,
                    },
                    "citations": {"enabled": True},
                    "cache_control": {"type": "ephemeral"},
                },
                {
                    "type": "text",
                    "text": "What does this document say about API features?",
                },
            ],
        }
    ],
)
print(response)
```

`citations` makes the text citable, and `cache_control` caches it for subsequent requests that use the same document.